**Question:** We gave our Claude Enterprise MCP tunnel our own certificate authority and its private key. It expires in four months, so I figured we'd swap it the week before. Reasonable?

**Answer:** That's too late. When you supplied a certificate authority (CA) together with its key, the replacement has to be finished more than 90 days before the CA's expiry date. With four months left, you have roughly one month to complete it.

In the other setups, where setup created the CA or you supplied only a server certificate, the cutoff is the expiry date itself. Either way the work is yours to schedule: the tunnel stack doesn't renew the CA, and requests through the MCP tunnel fail once the CA expires.